# Appointment Booking for GoHighLevel: What the Plugin Contains

Appointment Booking for GoHighLevel is a MakeBox plugin listed in the Claude marketplace. With it, a user can look at their GoHighLevel week and find times that are still free. It books, moves or cancels appointments once the user has approved. The plugin also confirms tomorrow's visits, lists no-shows (customers who missed their appointment) and blocks time off in the user's calendars.

## The connector

The plugin includes one connector, named Makebox Ghl. Its address is `mcp.makebox.ai`.

## The skills

Eight skills come with the plugin. Each has a name and a description that says what it does and which requests it is meant for:

1. `block-time-off`
2. `book-appointment`
3. `confirm-visits`
4. `find-free-times`
5. `handle-no-shows`
6. `more-gohighlevel-tools`
7. `move-or-cancel-appointment`
8. `show-schedule`

Seven of the eight concern the calendar and its appointments. The exception is `more-gohighlevel-tools`, which deals with the other parts of GoHighLevel.

## Reach beyond the calendar

The plugin's name is narrower than the scope its listing claims. The marketplace listing tells users: "You get all MakeBox tools for GoHighLevel, not only appointments". It puts the total at more than 700 actions and names the areas they cover as contacts, conversations, deals, workflows, invoices, emails, social posts, AI agents and more.